**Claude apps gateway: what applies after sign-in**

Claude apps gateway, the self-hosted service between Claude Code clients and a model provider, shapes a developer's session in three ways once that developer has signed in. The Claude Code model picker shows the models in the developer's `availableModels` allowlist. Managed settings, the policy that the gateway selects by identity provider group, apply at startup and refresh hourly. Usage telemetry routes to the organization's own collector.